MTD Spend is a column in the Spend limits by user section on Claude Team and seat-based Enterprise plans, the same section where Owners and Primary Owners set each member's monthly limit for usage credits (paid usage beyond a seat's included limit). Owners can use the column to track members' usage patterns and to optimize seat assignments.